"Which URL shows this one, which changes it, and which removes it?" The question comes from a developer at an escape-room franchise, whose booking agent keeps one container of logins per location and who expects three different addresses.

There is a single address. In the Claude Managed Agents API (beta), the container is a vault, where Anthropic manages credentials for the developer, and `/v1/vaults/{vault_id}` answers three methods:

| Method | Operation | Effect |
| --- | --- | --- |
| `GET` | GetVault | returns the vault's details |
| `POST` | UpdateVault | updates the vault |
| `DELETE` | DeleteVault | deletes the vault |

Updating uses `POST` on the vault's own path, whereas `POST /v1/vaults` without an ID creates a new vault. The franchise's admin code can build the URL once per location and vary only the method, sending `anthropic-beta: managed-agents-2026-04-01` each time.